**One name, two projects: identity after a claude.ai upgrade**

claude.ai has two kinds of project: classic projects and projects in the new projects experience. Moving from the first kind to the second is called an upgrade, and it does not convert a project in place. The classic project is archived, and a second project, the upgraded project, is created in the new projects experience under an ID of its own. People who use the project may think of it as a single thing, but the project tag endpoints on Claude Platform see two. These endpoints are in beta, with the beta header `ce-project-tags-2026-10-09`.

Three consequences follow for anyone who sets tags through the API.

First, acceptance proves little. The endpoints take either ID, so a request that carries the classic ID is valid. A tag set that way after the upgrade sits on the classic project and never reaches its successor. New work runs in the upgraded project, so labeling that work requires the upgraded project's ID.

Second, the pairing cannot be looked up. No field ties the classic ID to the upgraded ID, which means a program holding one of them has no property to follow to the other.

Third, the archived state is ambiguous. A classic project that is archived might have reached that state through an upgrade, with its new work running under a different ID. Check for this before deciding which ID to send.

Responses give one clue about the kind of project that was addressed. For a project in the new projects experience, the `claude_project_id` field holds the project's `chan_` ID.